**Some of our customers have EFS and some don't. What keeps the two kinds of traffic apart on Google Cloud?**

The Google Cloud project does. On Claude Models on Google Cloud (Google managed), a platform offering Enterprise Frontier Safeguards (EFS, beta) dedicates a project to end customers with EFS. Use other projects for your own traffic and for customers without EFS. On the models that EFS covers, the EFS project refuses requests that lack an active user profile.

Most EFS material is written for Claude Platform, where a workspace separates EFS traffic from everything else, so keep that difference in mind as you read it. A workspace still appears in one place here: you pass your default workspace's ID when creating an end customer's user profile.